**Q: My Claude Code plugin's local MCP server isn't working. Sometimes it never comes up, and other times it runs but the messages don't get through. Where do I look?**

The plugin-dev mcp-integration reference treats these as two problems for stdio servers, the Model Context Protocol (MCP) servers that Claude Code runs as child processes over stdin and stdout.

If the server won't start, check that the command exists and is executable, verify that file paths are correct, check permissions, and review the `claude --debug` logs.

If communication fails, make sure the server uses stdin and stdout correctly, look for stray print or `console.log` statements, and verify the JSON-RPC format. Stray output matters because stdout is for the MCP protocol; logs belong on stderr.